**Which Anthropic SDKs make me construct a params object before calling Claude? Comparing Java, Rust, PHP and Ruby.**

Java and Rust do. In both, `messages()` is a method, and the request is a `MessageCreateParams` object that you assemble with a builder, finish with `.build()` and hand to `client.messages().create(params)`. The Java version:

```java
var params = MessageCreateParams.builder()
    .model(Model.CLAUDE_OPUS_5_6)
    .maxTokens(1000)
    .addUserMessage("Define entropy.")
    .build();
Message message = client.messages().create(params);
```

The Claude API quickstarts for PHP and Ruby have no builder step. Their arguments go straight into the call, which is `$client->messages->create(...)` in PHP and `client.messages.create(...)` in Ruby:

```ruby
message = client.messages.create(
  model: Anthropic::Model::CLAUDE_OPUS_5_6,
  max_tokens: 1000,
  messages: [{ role: "user", content: "Define entropy." }]
)
```

Notice that neither PHP nor Ruby puts parentheses after `messages`.